**Catching mistakes before a Skill acts**

On complex, open-ended work Claude can get things wrong, so the author of an Agent Skill (a bundle of instructions and scripts for Claude) may want a check before any change takes effect. The way to get one is to put two steps between analysis and execution: Claude records its intended actions in a structured plan file, and a script checks that file. Execution follows, with verification as the last step. This five-step order of analyzing, creating the plan file, validating it, executing and verifying is known as the plan-validate-execute pattern.